**A long-running analyst for a company that lives on one cloud**

An agricultural cooperative does all its AI work in Microsoft Foundry and wants an agent that spends extended sessions reconciling crop reports. The lead developer assumes that the newest model will force a move elsewhere.

It does not. Claude Opus 5.6 (`claude-opus-5-6`), built for long-running agentic coding and knowledge work, was available in Claude in Microsoft Foundry when it launched on December 21, 2026. It was also offered on the Claude API, Amazon Bedrock (`bedrock-runtime`), Claude Platform on AWS, Claude Models on Google Cloud (Anthropic managed), and Claude Models on Google Cloud (Google managed).

One check comes first. The model requires 30-day data retention unless the organization is eligible to use it with zero data retention (ZDR). Organizations on a cloud platform, like this cooperative, and those using ZDR were told to confirm that they meet that requirement.